**Q: I thought my Claude chat was saved inside the Google Doc. It vanished on my other laptop, and now I wonder whether my coworkers can read it. Where does it live?**

It lives in your browser. Claude for Google Workspace, the beta sidebar for Google Docs, Sheets, and Slides, saves chat history in the browser per file and doesn't sync it across devices. A conversation won't be there in a different browser, in a private window, after clearing site data, or in a copy made with File, Make a copy.

Your collaborators cannot see the chat. They do see the edits Claude made, both in the file and in version history, attributed to you. On Enterprise plans, sessions from the extension are also available through the Compliance API, including prompts, responses, tool calls, and edits.